**Type-specific fields in `background_tasks` (Claude Code Stop hooks)**

Entries in `background_tasks`, the array of in-flight tasks in a Claude Code `Stop` hook's input, include certain fields only for certain task types:

| Field | Content | Present for |
| :- | :- | :- |
| `command` | Shell command line, capped at 1000 characters | `shell` tasks, and `monitor` tasks that run a command |
| `agent_type` | Subagent type name | `subagent` tasks |
| `server` | MCP server name | `monitor` and `MCP task` tasks |
| `tool` | MCP tool name | `monitor` and `MCP task` tasks |
| `name` | Workflow name | `workflow` tasks |

Other task types don't carry these fields.